Picture a coding agent on the Claude API that makes several calls and runs tools between them before handing back a result. The person waiting sits through each of those calls and each gap, which is why an agent's latency is taken over the whole task. When only one response is involved, the relevant duration is how long it takes until that response is complete, a measure named time to finish, or TTLT by some.